The list came back much shorter than a backend developer at a tutoring startup expected. He had asked the Claude API for the limits on his staging workspace, saw only one or two entries, and assumed that the request was broken or that most limits had been deleted.

What he saw is the normal default of List Workspace Rate Limits (`GET /v1/organizations/workspaces/{workspace_id}/rate_limits`), a beta endpoint of the Claude API. Its `include_inherited` query parameter defaults to `false`, and in that mode the response contains only the groups and limiter types that have a workspace-level override, meaning a value stored for this workspace in place of the organization's value. A group with no override is absent, and inside a listed group, limiter types without an override are absent too.

The default view suits the question "what was customized for this workspace?" To see inherited values as well, he sends `include_inherited=true`.